Claude Opus 4.1 (`claude-opus-4-1-20250805`) was retired on Aug 5, 2026. Claude Sonnet 4 (`claude-sonnet-4-20250514`) and Claude Opus 4 (`claude-opus-4-20250514`) were both retired earlier, on Jun 15, 2026. None of the three is available any longer on the Claude API, Claude Platform on AWS, Claude Models on Google Cloud (Anthropic managed) or Microsoft Foundry.